**Handling `incomplete: true` while streaming**

`incomplete: true` can appear when a content block closes in a Claude API stream. For requests that combine server-side fallback with Resumable Messages (beta, header `resumption-2026-10-08`), the client leaves out every block that closes with this flag. The position isn't left empty: the `fallback` block takes over the `index` that the dropped block had. Stream code should therefore expect that `index` to be used by two blocks, and keep only the `fallback` block.